`http_client` is the argument through which the Anthropic Python SDK accepts a customized HTTP client, for example one with a proxy or a transport. The SDK sends its Claude API requests with `httpx2`, an API-compatible fork of `httpx`, so the value must be an `httpx2` client. A client from the separate `httpx` package is rejected with a `TypeError`.

```python
from anthropic import Anthropic, DefaultHttpxClient

client = Anthropic(
    http_client=DefaultHttpxClient(
        proxy="http://my.test.proxy.example.com",
    ),
)
```